**Checking from Terraform whether a model can think**

Someone who manages Anthropic resources as code may need two answers about a model: whether it supports thinking, and which thinking type configurations it supports. The first answer is a read-only Boolean named `supported`. The second is a read-only nested attribute named `types`. Both sit together in one block of every model entry that the Anthropic Terraform provider's `anthropic_models` data source lists, and that block is `items.capabilities.thinking`.

```text
items.capabilities.thinking
  supported  (Boolean, read-only)
  types      (Attributes, read-only)
```